After a heavy sprint, Owen, who edits a podcast, went past his Claude plan's limits and was charged for the additional use. Now he's found a free refill offer and hopes that redeeming it will reverse those charges or put money back into his usage credits.

It will do neither. The offer is a Claude limit reset, given occasionally to eligible plans, and its job is to restore a usage limit: the five-hour session limit, the weekly limit, or weekly usage spent on Fable models, depending on type. Extra usage that Owen has already been billed for is not refunded, and his usage credit balance stays exactly as it was. The reset is still useful for the work ahead; he can redeem it in Settings > Usage with "Reset for free" to get his limit back.